A QA engineer testing a utility company's agent app sees it throw an error when a response arrives without the engagement details the code expected. He wants to know where the ID and status are nested and how to read them safely.

In the Zoom plugin's Contact Center web example (the plugin is a partner-built Claude plugin in anthropics/knowledge-work-plugins), the ID comes from `engagementContext.engagementId` and the status from `engagementStatus.state`. The same paths are used for API responses and for event payloads:

```javascript
// from API responses
currentEngagementId = ctx?.engagementContext?.engagementId || "";
render(currentEngagementId, status?.engagementStatus?.state);

// from events
currentEngagementId = evt?.engagementContext?.engagementId || "";
const state = evt?.engagementStatus?.state;
```

Optional chaining, the `?.` operator, yields `undefined` where a missing object would otherwise cause an exception. Adding `|| ""` turns an absent engagement ID into an empty string, which later checks such as `if (currentEngagementId)` treat as false. The status has no such fallback.